**What Organization settings shows a custom role member in Claude Enterprise**

Organization settings in Claude Enterprise displays only the sections that a custom role member's permissions cover. Sections they have no access to are hidden entirely. This differs from view access: a member whose admin permission allows viewing an area sees its pages as read-only, with the controls disabled.